**Files in and files out: how data crosses a Managed Agents session boundary**

A session in Claude Managed Agents (beta) runs its tools in a container, and in a cloud environment that container lives in Anthropic's infrastructure. The Files API connects the container to your application in both directions. Reference data travels in as uploaded files attached to the session as resources. Artifacts that the agent produces travel out through one directory, `/mnt/session/outputs/`.

The inbound direction takes two calls. The upload returns a file object, and its ID goes into the `resources` array as `file_id` when the session is created. In TypeScript:

```ts
const file = await client.beta.files.upload({
  file: fs.createReadStream("data.csv"),
});

const session = await client.beta.sessions.create({
  agent: agent.id,
  environment_id: envId,
  resources: [
    { type: "file", file_id: file.id, mount_path: "/data.csv" }
  ],
});
```

The outbound direction needs no upload step. Whatever the agent writes to `/mnt/session/outputs/` during the session is captured by the Files API automatically, and your application lists and downloads it afterwards. Two conditions apply. The agent must have the `write` tool or `bash` enabled, since it cannot create output files otherwise. The sandbox must also be a cloud one, because a self-hosted sandbox (one that runs in your own infrastructure) has no `/mnt/session/outputs/`.

The `beta` in `client.beta.files` matters for only one of these operations. Listing the files of a single session goes through the `beta` namespace so that the call can pass the `managed-agents-2026-04-01` header. Uploading and downloading work on `client.files` as well.